A school district's technology specialist is moving existing lesson materials into Zoom and needs to bring them in as new documents, then see where each one stands. The Import tag of the Zoom Docs API has two operations for this:

```
POST /docs/imports                      Createanewfilebyimport
GET  /docs/imports/{importId}/status    Getdocsfileimportstatus
```

POST `/docs/imports` creates a new file by import. GET `/docs/imports/{importId}/status` gets the file import status, where `{importId}` identifies the import. She sends both requests to the base URL `https://api.zoom.us/v2`. Importing is a separate operation from POST `/docs/files` (`CreateDoc`), which creates a new file. The Zoom plugin in Anthropic's knowledge-work-plugins repository lists these endpoints in its Zoom Docs reference and directs developers to the Zoom API Hub for each operation's exact scopes.